So that AI tools could be used safely with sensitive financial data, the manager of Norway's sovereign wealth fund set clear principles covering data confidentiality levels and security assessments. It also encouraged staff to build projects of their own and pass best practices to colleagues, an approach described as "learning by doing." Anthropic's financial services guide to building autonomous AI agents reports both as features of the Claude rollout at Norwegian Bank Investment Management (NBIM).